# Decision guide: keeping users in Claude Desktop on 3P

After an organization moves from Claude Enterprise to Claude Desktop on 3P (the desktop app running inference through a third-party provider such as Amazon Bedrock or Microsoft Foundry), the right controls depend on how settings reach devices.

**Devices managed by MDM or a bootstrap server**

Set `deploymentMode` to `3p` in the managed profile that sets your provider or bootstrap keys. The key needs Claude Desktop 4.16336.0 or later. Until every device has updated, also set `disableDeploymentModeChooser` to `true` in that profile, and in the bootstrap server's response if you use one.

**Devices managed by the Enterprise Admin Console**

Leave both of those keys unset. Turn on **Require this organization in Claude Desktop**, which makes people who belong to both the Claude Enterprise organization and the console organization switch. This setting does not enforce sign-in. Enforcement comes from `forceLoginOrgUUID`, a key in a machine-level managed profile that limits which organizations users can sign in to in Claude Desktop. Once the last wave of users has moved, remove the Claude Enterprise organization's ID from it, except for users who keep Claude Enterprise.

Console deployments also change the network plan. The hosts claude.ai, api.anthropic.com, and hcaptcha.com must stay unblocked. Tenant Restrictions limit claude.ai and api.anthropic.com to your organizations instead.

**Personal accounts, with either method**

Two features control personal accounts on your domain and network: Restrict organization creation and Tenant Restrictions. An organization that uses the console has to include the new organization's ID in the allowed list.